With autumn 2025 approaching, the maintainer of a gardening-calendar app listed the model IDs in its code and found two: `claude-3-5-sonnet-20240620` for planting tips and `claude-3-5-sonnet-20241022` for pest identification text. She wanted to know whether the newer snapshot would buy her more time than the older one.

It would not. Anthropic's deprecation notice of August 13, 2025 covered both Claude Sonnet 3.5 models and scheduled both for retirement on October 28, 2025. The recommended migration target was Claude Sonnet 4.5, for improved performance and capabilities:

```
claude-sonnet-4-5-20250929
```

Her task was to replace both IDs with that one ahead of the date. The retirement took place on October 28, 2025, after which all requests to the Claude Sonnet 3.5 models returned an error.